**I've worked on chat products before. Does WRTN treat its AI companions as a separate thing from its story characters, and does it check them for safety?**

Yes on both counts. WRTN, the consumer AI aggregator in South Korea and Japan, uses Claude's conversational abilities to build companions that hold meaningful dialogue while maintaining appropriate boundaries. Its story characters have specific storytelling roles, whereas the companion experiences aim to create, in the words of WRTN CPO and co-founder Djay Lee, "a new form of socialization between a human and an AI." Anthropic's case study also reports that WRTN carefully tests different models to make sure these companion interactions feel natural, meaningful and safe.